**Worked example: the files behind two rounds of an eval hill-climb**

A team runs the `/claude-api hillclimb` workflow on a Claude-powered support bot, with the cases split into train (read while iterating) and test. Each case runs for two reps, meaning two repetitions.

**Baseline.** The unmodified app runs first and fills `baseline/`. Its `results.jsonl` has one JSON object per case and rep, and `summary.json` is the per-variant header. Full transcripts go under `traces/`, one file per rep, such as `case_01_rep1.json` following the pattern `<id>_rep<k>.json`. Every case gets traces, yet the analyzer, which reads transcripts and proposes edits, receives only the train ones.

**Round 1.** A fresh analyzer reads the train traces and proposes one change: a rewrite of a tool description section. The loop applies it, reruns the full set and posts a status table. The folder `v1/` now contains:

```
v1/
  change.md
  change.patch
  results.jsonl  summary.json  traces/<id>_rep<k>.json
```

`change.md` gives the analyzer's explanation of what changed and why, while `change.patch` is the applied diff.

**Round 2.** The team's approach uses early rounds to try different levers (tool descriptions, the system prompt, `effort`) and learn where the headroom lies, so this round adds a new rule to the system prompt. A reworded line was passed over, because a round is spent only on a change large enough to show above the eval's noise floor. Results land in `v2/`, and the sequence repeats up to the agreed cap, here 8 rounds.